# Network hosts for Claude Desktop and claude.ai

An enterprise allowlist written for the standalone Claude Code CLI is incomplete for the graphical apps. The Claude Desktop app, and claude.ai when opened in a browser, fetch their application code and user content from content delivery network (CDN) hosts that Anthropic runs, and these hosts come on top of the ones the CLI needs.

## The Anthropic CDN hosts

The CDN hosts include `assets-proxy.anthropic.com` and the origins matching `*.claudeusercontent.com`, which serve artifacts inside Claude Desktop and claude.ai. Since application code arrives from the CDN, access to `claude.ai` by itself is not sufficient. On a network that permits `claude.ai` and denies the CDN hosts, both apps can fail to load.

## The widget domain

A separate domain supports one particular feature. Claude Desktop and claude.ai display some tool results as interactive widgets within the conversation, and the MCP Apps offered by some connectors are one example. The widgets are loaded from subdomains of `claudemcpcontent.com`, and those subdomain names are generated. The allowlist entry therefore has to be `*.claudemcpcontent.com`, with the wildcard left in place.

## Keeping the two domains apart

The names look alike and are easy to confuse in a proxy policy:

| Entry | What Claude Desktop and claude.ai load from it |
|---|---|
| `assets-proxy.anthropic.com` | One of the Anthropic CDN hosts for application code and user content |
| `*.claudeusercontent.com` | CDN origins that serve artifacts |
| `*.claudemcpcontent.com` | Interactive tool-result widgets such as MCP Apps |

Allowing `*.claudeusercontent.com` does nothing for widgets, which come from `claudemcpcontent.com` subdomains, so a network that supports both artifacts and widgets carries both wildcard entries.